A worktree directory that Claude created inside your repository but that no longer has its `.git` file is not removed when you delete its Claude Code background session. The directory remains on disk, and removing it is up to you. This applies to `claude rm` and to agent view (`claude agents`, research preview) alike. The worktree, a separate checkout where the session edited files, had its own branch, and that branch stays in the repository, so the commits on it are kept.